**Q: Spotted a clumsy phrase in a system message I sent Claude Haiku 5.5 eight turns ago. Can I polish it? And what about nudges I only need once?**

Don't edit it. Claude Haiku 5.5 is a model with preserved thinking, so thinking stays valid only while the content before it is unchanged. A `role: "system"` message sent mid-conversation through the Claude API has to remain for the rest of the conversation. Rewording it or deleting it invalidates the thinking that came after, and the request can get a 400 error.

Since these messages are permanent, send one only when something has actually changed. For a nudge that applies to a single turn, use a system message that clears itself, which spares you from removing it by hand.